`sts:TagGetWebIdentityToken` and its partner `sts:GetWebIdentityToken` matter on Claude Platform on AWS because of how the gateway works. Acting as the principal that sent the request, the gateway asks AWS STS for a JWT and passes that token on to Anthropic. A custom IAM policy has to grant both actions explicitly. Principals with administrator access already hold them, as do principals with the `AnthropicFullAccess`, `AnthropicLimitedAccess` or `AnthropicReadOnlyAccess` AWS managed policy.